To let a request hook see which settings apply to the current Claude call, the developer of a PHP meeting-notes service copies them into a global variable first. The copy drifts whenever one call overrides the client's defaults.

The Anthropic PHP SDK already hands those settings to middleware, the code that runs around each HTTP request. Its third argument is an `Anthropic\RequestOptions` object that merges the client's options with the options of the call. To read an option such as `fallbackState`, declare an optional third parameter:

```php
use Anthropic\Middleware;
use Anthropic\RequestOptions;
use Psr\Http\Message\RequestInterface;
use Psr\Http\Message\ResponseInterface;

final class OptionsAware implements Middleware
{
    public function handle(
        RequestInterface $request,
        \Closure $next,
        ?RequestOptions $options = null,
    ): ResponseInterface {
        // Read from $options here; never modify it.
        return $next($request);
    }
}
```

Here `$next` runs the rest of the chain and sends the request. Treat `$options` as read-only, because every middleware and every retry of the request shares that one object.